The deploy skill of the Deploy on AWS plugin, available in the Claude marketplace, is triggered by natural language. Example prompts are "deploy to AWS", "host on AWS", "estimate AWS cost" and "generate infrastructure". One prerequisite applies: the plugin requires the AWS CLI (command line interface), and that CLI must have credentials configured.